**We send PDFs to Claude as `file` sources. The counting endpoint takes the same payload, right?**

Not for that source type. The Claude token counting endpoint accepts PDFs only when they are base64-encoded in the request. A `document` block whose source is `file` or `url` works with the Messages API, but `messages/count_tokens` answers it with an `invalid_request_error`.

For the counting call, read the PDF's bytes, encode them and use this source shape:

```json
{"type": "base64", "media_type": "application/pdf", "data": "<base64 string>"}
```

Switching to base64 doesn't loosen anything else: the document has to meet the same PDF requirements that the Messages API applies. Image blocks are under the same restriction, so `url` and `file` image sources also need to be sent as base64 for counting.